Before opening the Desktop app, Marcus would like to know whether his GPU background code has mistakes. His Claude Code mod (a plugin) is named `glow`, and its shader file animates the Code tab's backdrop. The Claude Code CLI offers an optional check, run from `~/.claude/skills/`:

```bash
claude plugin validate ./glow
```

A passing shader prints `shader hooks/glow.ts: runs on any GPU`. If the output names a line in `glow.ts` as an error, that's the line to fix. Marcus instead sees `"ui.pointer" is not an event`, although the Code tab in his app is current. The CLI has its own version number, and a CLI older than v2.1.326 reports that message. He updates the CLI and runs the command again. The `Shader` element also requires Claude Code v2.1.326 or later in the Code tab itself.